**How to Get a Transcript and Find a Moment with the VideoDB Plugin**

These steps use the VideoDB plugin for Claude on a meeting recording. In the usage lines, angle brackets and square brackets mark text that the user supplies, and a vertical bar separates alternatives.

**1. Set up the project.** Run `/setup`. The command sets up VideoDB in the current project by covering three pieces: the SDK, the API key and the hosted MCP server. It finishes by verifying the connection.

**2. Get the words as text.** The `/transcript` command accepts a video or an audio file, identified by a YouTube link, a URL or an `m-` id.

```
/videodb:transcript <YouTube link, URL or m- id> [timestamps | speakers | srt | vtt | "translate to Spanish"]
```

For a meeting, `speakers` or `timestamps` are the natural options to add. The options `srt` and `vtt` name subtitle file formats, and a phrase such as "translate to Spanish" asks for a translation.

**3. Search the recording.** The `/find` command takes the same kind of video reference, followed by something to look for or a question.

```
/videodb:find <YouTube link, URL or m- id> <what to look for, or a question>
```

It matches the plugin's video-search skill, which finds a moment in a video or answers a question about it. That skill searches inside a single video, a library or a meeting recording, with requests such as "find where they talk about pricing".

**Cost.** With the VideoDB plugin, account credits are used for processing and for GPU sandbox compute.